To start capturing organization activity events and have the Compliance API turned on, an organization makes a single change to its Compliance Settings. Both effects come from setting `state` to `enabled`, written for example as `{"state": {"type": "enabled"}}` in the request body. That body goes to `POST /v1/organizations/compliance_settings`, the beta Claude API endpoint called Update Compliance Settings.